The maintainer of an open-source mapping library has a backlog of sprawling issues, some bundling several requests into one paragraph. Before he points coding agents at them, he asks what ought to happen between an issue being filed and an agent writing code.

One answer is CodeRabbit's planning agent, part of the orchestration layer the company built on Claude. It works in sequence. First it decomposes an issue into a structured plan. Next it validates that plan. The handoff to coding agents comes after validation. CodeRabbit put planning first because, across millions of code reviews, it saw that most issues in AI-generated code traced back to misalignment between what the developer meant and what the agent built. How the planning agent does this is one of the listed topics of the claude.com webinar "Plan First, Ship Faster: How CodeRabbit Built Agent Orchestration on Claude."